**"Permissions" for a custom Claude for Android widget**

"Permissions" is the menu item for taking back a custom widget's access to Claude or a connected app in Claude for Android. Open the widget's page, tap the menu at the top, tap "Permissions," and turn off the switch. The widget pauses until "Allow" is tapped again. If it uses a connected app or a scheduled task's data, the Claude app asks first, because the widget's saved data is deleted. To take back a website's access, delete the widget. Custom widgets are in beta on the Pro, Max, and Ultra plans.